**Surely any cookie from an outside company on Anthropic's websites is tracking I can decline?**

That isn't the case. Several third-party cookies serve security and are classed as Necessary cookies, which cannot be refused. Stripe's `__stripe_mid` lasts 1 year and is used on .anthropic.com and .claude.ai. Cloudflare has two: `__cf_bm`, with a lifespan of 30 minutes, and `cf_clearance`, with a lifespan of 1 year, both on .anthropic.com, claude.ai and .console.anthropic.com. Google also has various cookies for functionality and security on .google.com, and their lifespans vary. These Google security cookies are separate from the Google Analytics and Google Advertising cookies, which Anthropic lists under analytics and marketing.